# Questions and answers: how risk agents are set up

These answers draw on the risk management chapter of Anthropic's guide "The AI investment firm".

**Do the agents start fresh every day?**
No. According to the guide, the agents that risk teams are building keep context from one day to the next. A typical one works alongside risk managers on the firm's data, helping them account for each day's changes in risk across asset classes.

**Where does that carried-over context show up?**
The agent that drafts daily risk commentary uses it when risk managers come back with follow-up questions. Its answers draw on the context of prior days.

**Is there a record of how the commentary agent reached its conclusions?**
Yes. The guide says that this agent logs the reasoning behind everything it produces.

**What access does Claude Code have in model validation?**
Its access is read-only. With that access, Claude Code reproduces model results and checks the documentation against the code, and this work is done for validation reports.

**How are counterparties monitored?**
Scheduled agents do the watching. They follow ratings, spreads and news on prime brokers, exchanges, custodians and other counterparties.

**How do those scheduled agents get their information?**
The guide says that they watch counterparties through credit-data connectors.